A candidate speed-up for a Claude API workload can go unmeasured on several grounds during an eval-based latency search. It may need an eval, be out of budget, or sit above your cost limit. Its expected gain may be small, or it was not asked for. It may already be in the baseline (the current setup), not be available, or simply not apply here. Whichever holds is written into that lever's row of the options table, attached to the status "not tried".